No authentication request interrupts a developer on the way from an idea to a runnable session design in Claude Managed Agents onboarding. The developer describes the task, then settles the agent, then the environment, then the session. Two entry points share that order: the Console quickstart and the `/claude-api managed-agents-onboard` command. The philosophy they have in common is called "value before credentials".